**Q: I found what looks like a bug in the MCP Python SDK while poking at my server. The Inspector V2 folks maintain that too, don't they?**

They don't. Three areas are out of scope for the Model Context Protocol (MCP) Inspector V2 Working Group: the core MCP specification, MCP SDK maintenance (TypeScript, Python or any other language SDK), and MCP server implementations. A Python SDK bug falls under SDK maintenance, and a defect in a server's own code falls under server implementations. The group's remit is the `modelcontextprotocol/inspector` repository, including Inspector Core, the Web, CLI and terminal front-ends, and their tests. The TypeScript SDK is out of scope for maintenance too, although Inspector Core consumes it.